Does your self-hosted Claude Managed Agents stack have extra Compose files or its own project name? Each customization needs an environment variable in the terminal where you run the database restore. A custom project name is exported as `COMPOSE_PROJECT_NAME`. Extra files call for a complete list that doesn't skip `docker-compose.yml` or any `docker-compose.override.yml`, and the list goes in `COMPOSE_FILE`:

```bash
export COMPOSE_FILE=docker-compose.yml:docker-compose.egress.yml
```